A revenue operations analyst has a set of Salesforce accounts that Claude matched to her reps' activity. She wants them grouped inside Common Room and asks how Claude will connect a CRM account to the right company there.

The link is the company's domain. In the roi-attribution skill of Common Room's partner-built plugin, the first step in saving attributed accounts as a segment is to find the matched Account records' organizations in Common Room by domain. Claude does this with the tool `commonroom_list_objects`, using objectType `Organization`.

The lookup comes first because the segment holds organizations: it is created with entityType `organization`, and the organizations found by domain are what Claude then adds to it with `commonroom_update_object`. Claude shows the analyst the segment's name and count and asks her before it creates the segment.